People who work at law firms, work in-house, or build legal tech may want expert guidance brought into their own workflow. A plugin in the Claude marketplace is aimed at those three audiences and supplies the guidance as legal AI skills, meaning practitioner-authored instructions for specific legal workflows. Its name is Lawve AI.